On his first day with a team that builds a Windows study-group app, Kwame is asked to add a gallery of participant video. He has seen two ways to show video in the Zoom Video SDK and wants a simple rule for choosing.

The Zoom plugin's Windows Video SDK guide, in Anthropic's knowledge-work-plugins repository, gives one: "Use Canvas API for standard video display. Use Raw Data Pipe only when you need frame-level access for AI, effects, or custom recording." The Canvas API has the SDK render into the app's window, while the Raw Data Pipe delivers YUV420 frames that the app must convert and draw at a cost in CPU and code. A gallery needs no AI, effects or custom recording, so Kwame starts from `user->GetVideoCanvas()`.